A platform architect is choosing how employees will be authorized for her organization's Model Context Protocol (MCP) servers. Two questions remain on her checklist: can the organization account for how access to these servers was authorized, and can staff skip a separate approval for every tool?

Both point to MCP's Enterprise-Managed Authorization extension. It suits organizations whose compliance requirements call for an auditable authorization trail for all MCP server access. It also suits organizations that want employees to reach MCP tools with their existing corporate single sign-on (SSO) credentials, without per-service authorization flows.

The extension routes decisions through the organization's identity provider (IdP), the system behind corporate logins. Employees authenticate with their corporate identity, and the IdP grants or denies access to each MCP server based on organizational policy. The extension's identifier is `io.modelcontextprotocol/enterprise-managed-authorization`.